# How to fill a PDF that has fillable fields, following the anthropics/skills pdf skill

FORMS.md, part of the pdf skill in Anthropic's anthropics/skills repository, gives Claude four steps for a PDF that already contains fillable form fields. The scripts are run from the directory where FORMS.md sits.

**1. List the fields.**

```
python scripts/extract_form_field_info.py <input.pdf> <field_info.json>
```

The result is a JSON list. An entry carries a unique `field_id`, a `page` number counted from 1, and a `type`, which is one of "text", "checkbox", "radio_group" or "choice". The general entry format also has a bounding box called `rect`.

**2. Look at the pages.**

```
python scripts/convert_pdf_to_images.py <file.pdf> <output_directory>
```

This produces one PNG image for each page. Claude is told to analyze these images to determine the purpose of every form field.

**3. Write the values.** Claude creates `field_values.json`, in which each entry has four keys: `field_id`, `description`, `page` and `value`. Two of them have to agree with step 1. The `field_id` must match the ID that `extract_form_field_info.py` reported, and `page` must equal the page value recorded in field_info.json.

**4. Produce the filled PDF.**

```
python scripts/fill_fillable_fields.py <input pdf> <field_values.json> <output pdf>
```

Besides writing the output file, this script checks that the supplied field IDs and values are valid. When it prints error messages, the skill directs Claude to correct the fields concerned and run it again.